Pursuit, a plugin listed in the Claude marketplace, says it helps sellers generate more pipeline, meaning a larger flow of prospective deals. Its stated method is to surface verifiable buying intent from public sector buyers 6-18 months before a government solicitation exists. Both the time window and the description of the intent as "verifiable" are Pursuit's own claims about its product.